Anthropic's Feature Development Plugin (`plugins/feature-dev` in `claude-plugins-official`) does not begin a feature by writing code. It first takes the user through understanding the codebase, then through clarifying questions and architecture design, and it also covers ensuring quality. The plugin's README claims that working this way produces better-designed features that integrate with the code a project already has.